A systems programmer is skeptical that AI agents can move a large project from one language to another. She asks a colleague for a real case with numbers, including whether it shipped.

The case Anthropic gave in its May 28, 2026 announcement is the rewrite of Bun. According to Anthropic, Jarred Sumner used dynamic workflows in Claude Code, a feature that runs many subagents in parallel under scripts Claude writes, to port Bun from Zig to Rust. The reported figures are roughly 750,000 lines of Rust, 99.8% of the existing test suite passing, and eleven days from first commit to merge. On her last question, the port was not yet in production at the time of the post. Anthropic said all of the work was handled by dynamic workflows and that Sumner would write more about it in the future.